Halfway through an overnight job, a data analyst's laptop crashed. Several phases of his multi-step process had already finished, and he does not want to redo them just to recover the ones that never completed.

If the job was a run of the Vouch plugin, vouch-resume covers this case. It resumes a failed or interrupted vouch run by re-running the phases that are in the failed or skipped state, and it leaves completed phases undisturbed. The finished work stays as it was, and only the unfinished phases are attempted again.

A crash is one of the situations the Vouch listing names for vouch-resume. Another is after topping up the budget: vouch-run debits the budget per stage, and once more has been added, vouch-resume picks the run back up.